**I'm new to the beta Claude Messages API, and a response just came back with `stop_details` of type `pause_turn`. Did something break? Do I have to start over?**

You don't need to start over. The `stop_details` object gives structured information about why output stopped, and `type: "pause_turn"` tells you that the server paused the turn. Continuing is up to you as the caller: send the request again, and put the paused response's content at the end of `messages` in an `assistant` message.

The follow-up request needs one more thing. It either sends the resumption token or disables `resumption`. Check `stop_details.resumption` on the paused response: when its `type` is `"available"`, it holds a `token`, which you pass as `resumption: {"type": "enabled", "token": "..."}`.